`CMA_MCP__ALLOWED_HOSTNAMES` is an environment variable in self-hosted Claude Managed Agents that overrides `mcp.allowed_hostnames` in the settings file. The override applies whenever the variable is set, even to an empty value. If it is set when you allow hosts for workload authorization grants (beta, per-agent OAuth tokens), change the variable too.